**Do I really have to annotate individual message blocks to get caching out of the Claude Messages API? That's what I remember having to do.**

No. Automatic caching is the easiest route: put `"cache_control": {"type": "ephemeral"}` at the top level of the request body, and the system applies the breakpoint to the last cacheable block. In the Python SDK:

```python
client = anthropic.Anthropic()

response = client.messages.create(
    model="claude-opus-5-6",
    max_tokens=1024,
    cache_control={"type": "ephemeral"},
    system="You are a patient chess coach.",
    messages=[{"role": "user", "content": "Explain the Sicilian Defense."}],
)
```

Block-level markers remain available as the alternative, called explicit cache breakpoints. You place `cache_control` on at least one individual content block, which gives finer control over what gets cached. A prompt can carry up to 4 of them.